If a project installs Claude Code or the Agent SDK, `npm ci` and updates of that package should be run outside the sandbox, according to the Claude Code changelog. The advice applies on macOS and Linux. It follows from a change in version 2.1.346, which made Claude Code's own program read-only inside the Claude Code sandbox.